A solar installer's panel-layout tool, written in Python, has a single Claude API call on `claude-opus-4-6` with `thinking={"type": "enabled", "budget_tokens": 10000}`. The developer wants the latest Opus model and needs to know which lines change.

The old line is extended thinking, with a manually chosen budget. Its replacement is adaptive thinking, where Claude determines how much to reason, paired with an effort level:

```python
client = anthropic.Anthropic()

client.messages.create(
    model="claude-opus-5-6",
    max_tokens=16000,
    thinking={"type": "adaptive"},
    output_config={"effort": "high"},
    messages=[{"role": "user", "content": "..."}],
)
```

As in Anthropic's migration example, `max_tokens` stays at 16000, the model becomes `claude-opus-5-6`, the budget disappears, and `output_config` is added. The value `high` is only an example level and is not derived from the 10000 budget. Changing the model alone would fail, since Claude 4.7 and later models return a 400 error for `budget_tokens`.